**Three turns caught between request and summary**

An electronics hobbyist's circuit-debugging assistant passes Claude's reasoning, delivered as thinking blocks, back with every request. While a summary of the older discussion is being prepared, the user asks three more questions. The developer wonders what becomes of those exchanges and their reasoning.

With background compaction (Messages API beta on select models, header `compact-2026-09-04`), those three exchanges are kept turns: they remain after the returned compaction block, which replaces only the messages that were sent for summarizing. Their thinking carries a condition. On a model with preserved thinking, when thinking blocks are sent back, the thinking in kept turns is valid only as long as the conditions for kept thinking hold.

In practice, the assistant appends new turns without editing earlier history and sends the swapped history on the very first request after the block arrives, so that thinking produced during the wait stays valid.